A CI job and a developer's laptop call for different authentication in Claude Managed Agents (beta) on the Claude API. For the CI job, or for a server with an identity provider, the method to configure is Workload Identity Federation rather than a command-line sign-in. On the laptop, during local development, the recommended path is to install Anthropic's command-line tool, `ant`, and sign in with it:

```bash
ant auth login
```